Finishing an admin session on a Claude Console organization means making sure the `ant` CLI's `org:admin` profile is no longer the active one. How to do that depends on your profiles. Someone whose only profile is the admin one has nothing to return to, so the cleanup is server-side token revocation plus removal of all profiles and credentials, done by `ant auth logout --all`. Someone with another profile reactivates whichever was in use before signing in, for example with `ant profile activate default`.